**"We just bought credits and it still fails"**

Two explanations fit this report from a customer billed through Claude Platform OAuth linked billing (beta). The purchase may not have applied yet, which can take some time, and the remedy is to send the request later. Or the balance, though above $0 USD, consists of credits that can't pay for linked billing requests. Either situation can make the Claude API return `402 linked_organization_spend_limit_reached`. During the delay, an organization that previously had no billing set up might see `403 user_profile_not_billable` instead.